`isToolpathValid` is treated as necessary but not sufficient by the CAM path, the Fusion timing route in Claude for Manufacturing's quote-build skill, which notes that a valid toolpath has cut the wrong region before. After generating a toolpath and polling `isGenerating` / `hasToolpath` (clearing any existing toolpath before regenerating), the skill reads the toolpath points and compares them with the operation's intent: outside the boss, inside the pocket, within the hole. It records points read, points inside the intended region, and pass or fail. An operation that fails is not timed.